**Q: Full curl for changing a Managed Agents session's title on Google Cloud (Anthropic managed), please.**

Here is a complete call to the Update Session operation, which is in beta:

```bash
curl https://claude.googleapis.com/v1/projects/$ANTHROPIC_GOOGLE_CLOUD_PROJECT/locations/global/workspaces/$ANTHROPIC_GOOGLE_CLOUD_WORKSPACE_ID/invoke/v1/sessions/$SESSION_ID \
    -H 'Content-Type: application/json' \
    -H 'anthropic-version: 2026-10-21' \
    -H 'anthropic-beta: managed-agents-2026-04-01' \
    -H "Authorization: Bearer $(gcloud auth application-default print-access-token)" \
    -d '{
          "title": "Order #1234 inquiry"
        }'
```

Set `ANTHROPIC_GOOGLE_CLOUD_PROJECT`, `ANTHROPIC_GOOGLE_CLOUD_WORKSPACE_ID` and `SESSION_ID` first, because all three are part of the URL. The `gcloud` subcommand prints a Google access token from application default credentials, and the shell inserts it as the Bearer value. Since the workspace ID is in the path, the command has no `anthropic-workspace-id` header. Replace the `title` string with your own text, from 1 to 500 in length.